# Support reply: a nightly job that lists session files

*A developer wrote that their nightly CI job lists the files of a Claude Managed Agents session with the `ant` CLI, that a TypeScript rewrite is planned, and asked whether either version needs a beta setting.*

Thanks for the details. Both versions need one.

A session is one run of your agent, with its own container. To see only that session's files, you filter the Files API's `files.list` by `scope_id`. The Files API in general is out of beta and takes no beta header, but this filter is an exception and requires `managed-agents-2026-04-01`, a header of the Managed Agents beta.

For the job you have today, the command is `ant beta:files list --scope-id`, and it needs the `--beta` flag alongside:

```bash
ant beta:files list --scope-id "$SESSION_ID" --beta managed-agents-2026-04-01
```

For the rewrite, please don't count on the SDK to fill the value in. The `client.beta.files` namespace does not add `managed-agents-2026-04-01`, so this call goes out without a header that it requires:

```typescript
await client.beta.files.list({ scope_id: session.id });
```

Name the beta in the call:

```typescript
await client.beta.files.list({
  scope_id: session.id,
  betas: ["managed-agents-2026-04-01"],
});
```

If some step of your pipeline ever makes the request over raw HTTP, there is no flag and no `betas` array. You send the header line directly:

```
anthropic-beta: managed-agents-2026-04-01
```

The value is identical in all three interfaces. What differs is the carrier: `--beta` for `ant`, `betas` for the SDK, and `anthropic-beta` for plain HTTP.